To control which local programs Claude Code may launch as stdio MCP servers, an administrator lists the precise command lines in the `allowedMcpServers` allowlist. As soon as one command is listed, a stdio server's name no longer gets it through, so `serverName` entries stop applying to that transport. A dropped or added argument breaks the match, though `env` values aren't compared, and servers exempt from the allowlist check still load. The entry type is `serverCommand`:

```json
{ "serverCommand": ["npx", "-y", "@modelcontextprotocol/server-filesystem", "."] }
```